**How to attach a model-written file to an eval trace**

This procedure applies to the Claude API eval hill-climbing workflow, where each round of changes to an app is stored in a variant directory such as `baseline/` or `v2/`. Suppose the app generates an HTML page per case and reviewers need to see it.

1. Save the file under the variant directory for the round, for example `v2/out/case_3.html`.

2. Find the turn that produced it in the trace file, `traces/<id>_rep<k>.json`, which is the verbatim conversation stored as a JSON list of turns. Add an `attachments` list to that turn. The full report viewer draws the artifact beneath it.

```json
{"role":"assistant","content":"...","attachments":[{"kind":"html","ref":"v2/out/case_3.html"}]}
```

3. Express `ref` relative to the flow root, the directory that holds the variant directories. The path therefore starts with `v2/`.

4. Attach the output once. The full viewer gives each artifact a single slot: a turn with `attachments` loses the inline-render toggle that fenced blocks in its text would otherwise get, and the response text is shown as plain source.

5. Check the file size. Files below roughly 2 MB are embedded in `report.html`. Bigger files remain download links, which keeps the report from growing too large.

Step 3 still applies when only the lite report is available. That report draws no artifacts and simply links each trace file. The user and the analyzer, which reads transcripts between rounds to propose changes, open the referenced files directly from those paths.